**The response specification in a supplier quote request**

A response specification is the part of a quote request that tells suppliers what format their bids must take. The supplier-quote-request skill in the Claude for Manufacturing plugin covers it in a reference file, `bid-comparability.md`, which calls it "the highest-leverage line in the whole package" and the one most often left out.

The argument rests on what happens without it. One supplier prices per piece and another per lot. Tooling arrives included, quoted separately or amortized, and freight terms differ. The buyer has to convert everything to one basis after the fact and guess at whatever went unstated, so the finished comparison is partly the buyer's own reconstruction. Fixing the format before bids are written is, in the reference's view, what makes the later comparison honest.

Eight items make up the bid structure that the reference says to mandate: unit price at each quantity, tooling and NRE (non-recurring engineering charges) priced separately, tooling ownership, lead time, minimum order quantity, currency stated explicitly, the period for which the price is valid, and any exclusions or assumptions. It observes that the minimum order quantity frequently turns out to exceed the quantity quoted, and it wants exclusions and assumptions listed rather than implied.

The format also needs enforcement, since a required format that carries no consequence is only a suggestion. The request should say plainly that a bid in a different shape goes back to the supplier for restatement and will not be normalised on the buyer's side. According to the reference, most suppliers comply immediately, because the request is reasonable and the alternative costs them time as well.